A reviewer deciding whether preserved-thinking fixes paid off on the Claude API needs a comparison for each traffic class. Every class gets the baseline eval score, the score before fixes and the score after fixes, along with token usage and the number of dropped `thinking` blocks before and after. Those two drop counts come from the runs using `drop_block`, which discards reasoning invalidated by history edits: Arm 2 for the unfixed harness and Arm 3 for the fixed one. This side-by-side layout is how the three-arm protocol reports its outcome.